Leaving a Go struct empty looks like a natural way to say "no previous message", but for Claude API cache diagnostics it is a trap. The empty form results in nothing being sent, even though `Diagnostics` belongs on every turn.

```go
Diagnostics: anthropic.DiagnosticsParam{},                                        // sends nothing
Diagnostics: anthropic.DiagnosticsParam{PreviousMessageID: param.Null[string]()}, // correct first turn
```

What the first turn requires is an explicit null in `PreviousMessageID`. The Claude Go SDK builds one with `param.Null[string]()`, imported from `github.com/anthropics/anthropic-sdk-go/v2/packages/param`.